An in-house lawyer at a trucking company receives a question from operations about a new practice. She suspects that national rules and the rules of a particular state may both have something to say, and she does not yet know which legal test controls the answer.

For this situation, the Midpage Legal Research plugin for Claude supports research in federal law and in state law. It also supports identifying governing standards, meaning the legal rules or tests that control an issue. The plugin connects Claude to US case law, statutes, regulations and agency guidance.

She can describe the practice to Claude, ask it to research the federal side and the state side, and ask which standards govern. Among the plugin's tools are `searchLaws` and `analyzeLaw`. A Midpage account is required before she can use it.